A contributor has been writing a helper for a Claude API feature that isn't released yet. This morning the branch underneath her work was rewritten, and her commits now sit on history that no longer matches it.

The rules that the Claude SDKs and the CLI share, recorded in the CLAUDE.md of anthropics/anthropic-sdk-rust, anticipate this. An unreleased API feature has its own branch, and hand-written work for that feature targets it. Those branches get force-pushed, so contributors rebase with this command:

```
git rebase --onto <new-base> <old-base-sha>
```

She puts the current feature branch in place of `<new-base>` and the SHA of the commit she originally built on in place of `<old-base-sha>`. Her pull request keeps targeting the feature's branch.